**Datarails FinanceOS on Claude's plugin marketplace**

Datarails FinanceOS has a listing on Claude's plugin marketplace at claude.com/marketplace/plugins/datarails-financeos. The listing summarizes its function in one line: "Query and analyze your company's consolidated financial data from Datarails FinanceOS." It offers an "Add to Claude" link and describes a connector that links Claude to a company's finance data held in Datarails, followed by a list of the tools the connector provides.